**Q: Can I untick the permissions I don't want when installing the Claude GitHub App? Our org only allows what the Claude Code GitHub Action actually uses.**

You can't untick any of them. GitHub doesn't support accepting a subset, so installing the official Claude GitHub App means granting its entire permission set.

The alternative is to create your own custom GitHub App with just Contents, Issues, and Pull requests, which are the permissions the Claude Code GitHub Action uses. The Action's setup guide at https://github.com/anthropics/claude-code-action/blob/main/docs/setup.md walks through it.

Know the limit before you choose this route: a custom app works only for the Claude Code GitHub Action. If your team also wants Code Review or web auto-fix, those features still need the official Claude GitHub App.